**I tried to open a background session from Claude Code's agent view and got "Couldn't start the background service". The reason says the service exited before it became reachable, then "nothing on stderr". Is this some other bug than the "Couldn't reach" one a coworker saw?**

It's one failure with two openings. The background service, the process that hosts background sessions, exited before it accepted connections. Opening a session from agent view puts the reason after `Couldn't start the background service`, while the other form wraps that same reason inside `Couldn't reach the background service (...)`.

As for `nothing on stderr`, it takes the place where the service's first error line would normally be quoted. Claude Code shows it when the service exited without printing anything.